The canonical order for a Zoom Video SDK session, as set out in the session lifecycle reference of the partner-built Zoom plugin in Anthropic's knowledge-work-plugins repository, has six steps:

1. Create the client.
2. Call `init`.
3. Call `join`.
4. Get the stream with `getMediaStream`, after joining.
5. Start audio/video and render based on events.
6. Leave the session and clean up.

The reference attributes many "video not showing" and "audio not starting" problems to calls made outside the proper order.